Diego asked his test-running Claude Code session to ping his main session after every single test file. Soon `Cross-session messages (12) were dropped` showed up, and he wondered whether the main session had at least glimpsed those updates, or whether he should have Claude fire them off again.

He should treat them as never seen. When a recipient session's inbox on the same machine discards cross-session messages, the messages Claude sends between your sessions, Claude in that session did not read them. Claude Code tells the sending Claude the same thing, and instructs it to fold whatever still matters into one later message instead of resending right away.

The lasting fix is a change in habit: sessions that trade frequent updates should send fewer, larger messages. Diego tells the test session, "Send one report when the whole suite finishes," replacing the stream of pings with a single summary.